**Worked example: routing three product plans through the Zoom Video SDK skill**

The `build-zoom-video-sdk-app` skill lives in `partner-built/zoom-plugin` within the anthropics/knowledge-work-plugins repository. It offers a Zoom Video SDK guide for each of Web, Android, iOS, React Native, Flutter, Windows, macOS, Linux and Unity. Suppose three teams each plan a custom video product and need to know which guides to read.

*Team A wants a Nuxt site and a Flutter companion app.* The site belongs to the Web Video SDK, which the skill identifies as JavaScript/TypeScript. The web guide's framework integration example covers Vue/Nuxt alongside Next.js, and a separate example treats the official React hooks library. For the phone app, the skill characterizes Flutter as an event-driven mobile wrapper and supplies a tokenized session join example. Had the team chosen React Native, it would find a mobile wrapper with a helper/event architecture and its own example of that tokenized join flow.

*Team B is writing separate native phone apps and a Mac client.* The Android guide is summarized as native mobile custom UI with tokenized sessions. Its iOS counterpart is likewise native custom UI, but the skill notes a delegate-driven lifecycle. The Mac client maps to the macOS guide, meant for native desktop apps that have custom session windows.

*Team C is adding video to a game and also needs a headless bot.* The game maps to the Unity wrapper, which the skill ties to game-engine integration and scene-driven UX. The bot maps to the Linux C++ SDK, intended for headless bots. Linux shares raw media capture and injection with the Windows C++ SDK, which the skill aims at desktop applications.